**Practice problems: the cost of changing effort on the Claude API**

Effort is a request setting that trades cost for intelligence. All figures are Anthropic's measurements at list prices with the 5-minute prompt cache.

**Problem 1.** A conversation of 101,000 tokens is cached on Claude Opus 5.5. How much does a per-message effort change save on one request, compared with a top-level change?

*Answer.* In the October 2026 test, the prompt side cost $0.41 top-level and $0.020 per message, a difference of $0.39. The pairs were $1.02 and $0.025 on Claude Fable 5.1, and $0.20 and $0.010 on Claude Sonnet 5.5.

**Problem 2.** Which prices applied to the same conversation on Claude Haiku 5.5?

*Answer.* Long context prices, since the requests exceeded 100,000 prompt tokens. Reading the conversation from cache cost $0.005. A top-level effort change cost $0.052, roughly ten times as much, and a system prompt edit cost $0.063.

**Problem 3.** A triage agent on Claude Sonnet 5 must go from low to default effort and gain one tool. Rank three schedules by session cost.

*Answer.* From the August 2026 test: $0.75 with both changes on the first request after the first compaction (the summarizing of a long context), $0.92 on the request that triggered it, and $0.95 at requests 12 and 17.

**Problem 4.** The arm that changed nothing cost $0.81 per session. Why did an arm with two cache-breaking changes cost less?

*Answer.* That August 24, 2026 baseline (five sessions per arm, priced from the usage fields) ran at default effort from start to finish, while the changing arms began at low effort. The gap reflects those low-effort requests and a second compaction in two baseline sessions, not caching.